A large Message Batch on the Claude API can send many OpenTelemetry spans, and they can be switched off for a single batch at the time it is created. The way to do so is to mark the batch's create request as not sampled. An application that uses the Anthropic SDK gets the sampled flag from its own sampler. On the request itself, the flag is carried by the `traceparent` header, shown here with the flag off:

```http
traceparent: 00-4bf92f3577b34da6a3ce929d0e0e4736-00f067aa0ba902b7-00
```